# Oral exam practice: explaining on-demand compaction aloud

These prompts and model answers cover on-demand compaction, a Claude API beta (header `compact-2026-09-04`) that returns a signed `compaction` block summarizing the messages in a request.

**"Who deletes the old messages?"**
The application does. It removes exactly what it submitted for summarization and moves the block to the front of `messages`. Threshold compaction reverses both points: the block trails the summarized messages, and the API discards them for the developer.

**"My request returned normally after the swap. Am I done?"**
Not necessarily. A request missing the block can succeed while Claude works with no summary. A request that keeps summarized messages after the block can also be accepted, and those messages reach Claude again. Checking the message list directly is how these two mistakes are found.

**"An assistant reply showed up while the summary was in progress. Should I discard it?"**
No. The summary doesn't include it, so it goes right after the block, unchanged. The history then starts with two `assistant` messages, which is fine as long as the block is first. The API puts the summary at the block's position and passes on each later message as it is. Compaction in the background depends on this.

**"The conversation has grown long a second time. What now?"**
Send `compaction` again on the history that begins with the block. The block that returns summarizes the previous summary along with every message after it. The old block is retired, and later requests carry the newest one only.

**"Why is appending the returned message to the history wrong?"**
Appending leaves the summarized messages in front of the block, and the API answers with a 400 error, `compaction_block_misplaced`.